To see when Claude Code data sharing was turned on or off for an organization, query the Claude Compliance API activity feed for two types, one per direction. Enabling appears as `org_claude_code_data_sharing_enabled`, and disabling appears as `org_claude_code_data_sharing_disabled`. Either record includes an `actor`, while `previous_value` and `current_value` are optional and may be a boolean or null, so code that reads the feed cannot count on them being set.

```
GET /v1/compliance/activities?activity_types[]=org_claude_code_data_sharing_enabled&activity_types[]=org_claude_code_data_sharing_disabled
```